**One model, three ID strings**

A logistics company ships its shipment-tracking chatbot to customers on several clouds. The code hardcodes `claude-sonnet-5`, and the developer adding Amazon Bedrock support wonders whether the same string can be reused there.

Claude Sonnet 5 has a platform-specific model ID, and Amazon Bedrock is where it differs:

| Platform | Model ID |
| :-- | :-- |
| Claude API | `claude-sonnet-5` |
| Claude Models on Google Cloud (Google managed) | `claude-sonnet-5` |
| Claude Models on Google Cloud (Anthropic managed) | `claude-sonnet-5` |
| Microsoft Foundry | `claude-sonnet-5` |
| Claude Platform on AWS | `claude-sonnet-5` |
| Amazon Bedrock | `anthropic.claude-sonnet-5` |
| Amazon Bedrock (bedrock-runtime) | `global.anthropic.claude-sonnet-5` |

The developer should move the ID into per-platform configuration. Being on AWS does not settle the choice: Claude Platform on AWS takes the plain `claude-sonnet-5`, Amazon Bedrock adds the `anthropic.` prefix, and bedrock-runtime uses `global.anthropic.` in front.